# Sending images to Claude through the Messages API

Claude reads images as well as text in a Messages API request. An image travels as a content block, which is one item in the `content` array of a `user` message. The block has `"type": "image"` and a `source` object that tells the API where the picture comes from.

The `source` object has a `type` of its own, and three values are accepted:

- **`base64`:** The encoded image data is carried inside the request.
- **`url`:** The block holds a web address that references the image.
- **`file`:** The block references an image that was uploaded earlier through the Files API.

Separate from the source type is the media type, which names the image format. Four are supported: `image/jpeg`, `image/png`, `image/gif`, and `image/webp`. The two lists answer different questions. The source type describes how the image is supplied, and the media type describes what kind of image it is.

A message that holds an image usually holds a question too. In this JSON message, an image block with a `url` source is followed by a text block:

```json
{
  "role": "user",
  "content": [
    {
      "type": "image",
      "source": {
        "type": "url",
        "url": "https://platform.claude.com/docs/images/vision-example.jpg"
      }
    },
    {"type": "text", "text": "What is in the above image?"}
  ]
}
```

This `url` source consists of two fields, `type` and `url`. It carries no `media_type` and no `data`, and the calling code neither downloads nor encodes the picture.